A woman who handles the computer side of her brother's woodworking shop likes to know what an add-on connects to before she installs it. Her brother wants help loading product pictures onto Etsy, and she asks which outside service is involved.

The Claude marketplace page for the Bulk Photo & Video Upload for Etsy plugin answers this under "What's included." The plugin includes a connector named Makebox, and that connector connects to `mcp.makebox.ai`. Makebox is the entry that names an address, and it appears ahead of the plugin's five skills, which handle tasks such as uploading photos and adding listing videos. She can tell her brother that the plugin, which uploads photos and videos from a folder to many Etsy listings, comes with the Makebox connection to `mcp.makebox.ai`.